Staff at a software company each had one good session with Claude, then drifted back to old habits. The transformation lead wants results that repeat.

The Enablement phase of a Claude rollout targets this. Its goal is that every user has at least one skill (instructions for a specific task) they rely on and at least one plugin (a package of skills and connectors) installed.

The centerpiece is a hands-on skills workshop. Champions, the power users who build for their teams, run one per department, and every attendee builds at least one skill for their actual work. Supporting activities include:

- **Weekly office hours:** a 30-minute drop-in where the champion screen-shares, unblocks users and demos new skills.
- **Skill of the week:** one skill posted in the team channel with a short video of it running on real work.
- **Champion demo days:** a monthly cross-department show-and-tell.